`add_message` is called twice between requests to continue a conversation in the Anthropic Rust SDK (beta): once with Claude's reply and once with the next user message. The full pattern has three steps, with `params` holding the original request parameters and `client` the SDK client:

```rust
let reply = client.messages().create(&params).await?;
let params = params
    .add_message(reply)
    .add_message(MessageParam::user("Tell me more."));
let reply = client.messages().create(&params).await?;
```

The second Claude API call sends the extended parameters, which now include the first exchange and the follow-up.